How much an application has to build for a Claude API tool follows from where that tool's code executes. If the developer writes the schema and also runs the code, the tool is user-defined. If Anthropic publishes the schema and the application still handles execution, it is an Anthropic-schema tool. Those two kinds are both client-executed. When Anthropic runs the code as well, the tool is in the third category, server-executed tools.